Picture an AWS engineer asked to produce a key for a company's Claude customer-managed encryption keys (CMEK) setup. From the Claude side, the engineer needs the Anthropic organization ID, meaning the UUID alone with `org_` stripped off. Within AWS, the engineer must be able to create AWS KMS keys and set their policies, which corresponds to the permissions `kms:CreateKey` and `kms:PutKeyPolicy`.